Browsing public notification endpoints on Vybit, known as public vybits, and subscribing to them is one of the things Claude can do through a marketplace integration. The public side is covered by `vybits_browse_public` and `vybit_get_public`. Subscriptions have five tools: `subscription_create`, `subscriptions_list`, `subscription_get`, `subscription_update` and `subscription_delete`. All seven appear in the tool list of the Vybit Notifications plugin.